Helping scientists find their way through complex literature, form hypotheses and speed up biological discovery is the job of a set of AI agents that run on Claude through the Claude Platform. The organization behind them is a small, North American, life sciences nonprofit whose focus is research automation. Its name is FutureHouse, and Anthropic profiles it in a customer case study.